**`VideoClient` session lifecycle methods**

`VideoClient` is the root singleton of the Zoom Video SDK for Web, returned by `ZoomVideo.createClient()`. The Zoom plugin's "Singleton Hierarchy: Navigation Guide" groups five of its methods under session lifecycle. Three of them, `init`, `join` and `leave`, return `ExecutedResult`; the argument of `leave` is optional. The other two manage event handlers: `on` subscribes a callback to an event and `off` unsubscribes it, both returning `void`.

```
init(language, assets, options)   → ExecutedResult
join(topic, token, name, pass)    → ExecutedResult
leave(end?)                       → ExecutedResult
on(event, callback)               → void
off(event, callback)              → void
```